Archived classic projects need a second look when choosing an ID for the project tag endpoints, a beta feature for claude.ai projects. Archiving is what an upgrade does to a classic project, so an archived one might have been upgraded. In that case a separate upgraded project exists in the new projects experience, with its own ID, and new work runs there. Tagging that work calls for the upgraded project's ID instead of the archived project's ID.